On a food truck's tablet, an ordering assistant runs over a patchy mobile connection. Now and then a stock check finishes locally, the reply fails to upload, and that step of the agent's work never continues.

The assistant uses a Claude Managed Agents session with async tools, where the agent can go on with other work while calls are open. A call that waits on the client keeps waiting until it has an answer, so a lost reply leaves it open. Replies therefore deserve extra retries. The Python SDK's `with_options` raises the count for this request:

```python
def send(reply) -> None:
    client.with_options(max_retries=100).beta.sessions.events.send(session.id, events=[reply])
```

The developer routes both kinds of answer through this helper: `user.tool_confirmation` events, which allow or deny a call that needs approval, and `user.custom_tool_result` events, which return the output of a tool that the tablet's code ran. The value 100 is an example.